# Questions and answers: less common stop reasons and Resumable Messages

In the Claude Messages API, the `stop_reason` field of a successful response states why Claude stopped generating. These answers cover several values beyond the everyday `end_turn`.

**My server-tool request came back with `pause_turn`. How do I carry on?**
The server-tool loop ran up to its iteration limit. In a request without Resumable Messages, continue by sending the assistant content back to the API.

**What should my code do with `refusal`?**
Claude declined to respond. Under standard handling, consult `stop_details` in the response and then retry on a fallback model.

**Can I run the tool calls in a `schema_enforcement_failed` response?**
No. This rare value means that the output didn't match your schema. Discard the response and leave its tool calls unexecuted.

**What changes if I enable Resumable Messages?**
Resumable Messages is a beta feature under which one turn can extend over several requests. Once a request enables it, use the feature's own procedures in place of the standard steps and samples for `pause_turn`, `refusal`, `tool_use`, `max_tokens`, and `model_context_window_exceeded`. The answers above for `pause_turn` and `refusal` therefore hold only for requests that leave it off.

**When does `server_timeout` appear?**
This beta stop reason appears when the API ends a request that has Resumable Messages enabled, either at its server timeout or before it. Regard whatever content arrived as truncated.

**Is a `server_timeout` turn resumed unconditionally?**
Resuming depends on a check. Look at `stop_details.resumption`, and resume the turn if its type is `available`.